# How to set up Code sessions on SSH hosts in Claude Desktop

Claude Desktop v3.6556.1 (2026-10-22) changed three parts of SSH work in Code.

## 1. Get the host from your own command

The macOS and Linux apps gained SSH connections whose host comes from a command that you supply. Third-party deployments do not have this option.

1. Open your Claude Code settings.
2. Under `sshHostCommands`, add an entry with an `id`, a `name` and a `command`.
3. In the environment menu, choose "Create" with that entry's name.

## 2. Check the allowed folders

`allowedWorkspaceFolders` became stricter on SSH hosts. An entry that is not a full path for that host, or that contains `..`, is left out and allows nothing.

| Host | Accepted | Left out |
|---|---|---|
| SSH host | `~/work` | `work` |
| SSH host on Windows | `C:\work` | `\work` |

Symbolic links need attention as well. A link that is listed inside another listed folder is left out, so list the folder that it points to.

## 3. Pick the permission mode again

The release began saving a folder's permission mode separately for your computer, for each SSH host and for each WSL distribution. Two effects follow. A folder that was set to Bypass permissions starts in its default mode until you pick Bypass permissions again and confirm. On SSH and WSL, an earlier pick that was more permissive than the default no longer applies.